When the prompt cache misses in the Claude Messages API and the cause is unclear, the server can explain it. It needs a reference point: the `msg_...` id from the same client's previous `/v1/messages` response, sent in `diagnostics.previous_message_id` (256 characters maximum). The id here is a placeholder:

```json
{"diagnostics": {"previous_message_id": "msg_..."}}
```

After comparing the prompt fingerprints of the two requests, the API reports the divergence in `diagnostics.cache_miss_reason` if the cached prefix was not reusable. A conversation's opening request can opt in with `null`, since nothing precedes it.